The shared fast mode rate limit for Claude Opus 5.5 (`claude-opus-5-5`) and Claude Opus 5.6 (`claude-opus-5-6`) pools their traffic. On any platform where both models have fast mode, the Claude option for higher output tokens per second, a fast mode request to either one draws on the same limit. The two models do not each receive a fast mode allowance of their own there.